The head of operations at a real estate investment firm already has valuation templates that her analysts like, and she worries that an AI spreadsheet vendor will push a one-size-fits-all product. She wants to know how the company behind Crunched, an AI Excel analyst built on Claude, describes its aim. In Anthropic's case study, Philip Borge, CEO and co-founder of Crunched, said: "We're fundamentally changing how power users work in Excel." He described the method as automating all grunt work, one pain point at a time, and tailoring Crunched to each firm's specific needs. The case study calls this forward-deployed tailoring, meaning adaptation to each firm's modeling and data integration needs. In practice, Crunched fills out templates, links into input sheets, error-checks models and also builds models from scratch.